Roy Arsan (Applied AI, Anthropic) and Ivan Nardini (Developer Relations Engineer, AI/ML, at Google Cloud) presented a session on 1 September about the cost of Claude Code and its return on investment. The recording of that session is offered on demand on claude.com as a pre-recorded rebroadcast, under the title "How to control costs and show ROI for Claude Code on Google Cloud".